`processing_status` reads `"in_progress"` in the response to creating a batch on Claude's Message Batches API. That response has the `type` `"message_batch"` and an `id` for the new batch. The fields `ended_at`, `cancel_initiated_at` and `results_url` start out `null`, while `created_at` and `expires_at` hold timestamps, here 24 hours apart. The `request_counts` field is left out of this excerpt:

```json
{
  "id": "msgbatch_01HkcTjaV5uDC8jWR4ZsDV8d",
  "type": "message_batch",
  "processing_status": "in_progress",
  "ended_at": null,
  "created_at": "2024-09-24T18:37:24.100435Z",
  "expires_at": "2024-09-25T18:37:24.100435Z",
  "cancel_initiated_at": null,
  "results_url": null
}
```